# Exercise: sort four Claude integrations by the credential each should use

A workspace key is the legacy type of Developer API key on Claude Platform. It acts as no one, so it stays valid when the engineers who set it up are long gone. Moving off it gives a team better security and better observability. The right successor depends on one question: where does the code run?

Decide what each of these should use, then check the answers.

1. A production service that calls the Claude API with a workspace key, in an environment that has an identity provider.
2. A script that Mateo runs on his laptop, with the same workspace key pasted into his shell.
3. An unattended report generator on a shared server that has no identity provider.
4. A new application that will call Claude through Claude Platform on AWS.

## Answers

**1. Workload Identity Federation.** A workload with an identity provider can use this method, and it needs no long-lived key.

**2. CLI sign-in.** Code that a developer runs on their own computer can sign in with the CLI, so Mateo doesn't need a new Developer API key either.

**3. A service account key.** The generator fits neither of the first two cases, and all such code takes a personal key or a service account key. A personal key acts as one person and suits a tool that only that person runs. This job is shared and unattended, so a service account key is the better type, because it keeps working when one person leaves.

**4. A key from the AWS Console.** Claude Platform on AWS is a special case. It has its own keys, and the AWS Console is where you create them.